A prompt suggestion in Claude Code is a proposed prompt shown in the prompt input, such as a follow-up step offered after Claude responds. Using one takes two key presses. Press `Tab` or `Right arrow` to place the suggestion in the prompt input, then press `Enter` to submit it. If you don't want it, start typing and the suggestion is dismissed.